Three values describe a media permission's state: 'granted', 'denied' and 'prompt'. A page embedding a Zoom web SDK can read them from the `state` property of the results of `navigator.permissions.query({ name: 'camera' })` and `navigator.permissions.query({ name: 'microphone' })`. The Zoom plugin for Claude shows this check in its Web SDK Embedding guide, in a function named `checkPermissions()`.